**If my results helper decides not to store a progress update, do I drop it and carry on?**

No. Keep that update's output and send no request. This applies when you extend Anthropic's "Build an async tool loop" tutorial for the Claude Messages API, whose program sends no progress updates (new output from a call that is still running).

The helper that adds results to the history must distinguish a call's first running result from a later update, and it needs something other than `status` to do so, because that field is the same in both. Another piece changes too. The tutorial's code that waits for and collects results handles only calls that finish, so make it handle new output as well.